**Telling subagent messages apart in a TypeScript Claude Agent SDK stream**

Separating a subagent's messages from the main agent's takes one test: a streamed message that comes from inside a subagent has `msg.parent_tool_use_id` set. Linking that message to the subagent's task events, such as `task_started`, takes a second value. Those events carry a `task_id`, and the same value appears on the subagent's assistant and user messages as `msg.agent_id`. That second field is available from TypeScript Agent SDK v0.3.292 onward, so check that it exists before using it.

```typescript
if (msg.parent_tool_use_id && msg.agent_id) {
  console.log(`  agent_id: ${msg.agent_id}`);
}
```